A price-comparison tool for restaurant suppliers has Claude read vendor PDFs, sales-call transcripts and supplier web pages. One afternoon a summary comes back praising a single vendor in odd terms, and the developer finds a line of tiny text in that vendor's PDF addressed to the AI. Nobody typed a prompt, yet someone tried to give Claude orders.

Files, transcripts and web pages can all carry hidden instructions. For a non-promptable offering on Claude Platform, one whose limits the product enforces, protecting against them is a guardrail that limits instructions. It has two parts. First, follow Anthropic's guidance on indirect prompt injection, the term for instructions that arrive inside content like this. Second, connect only the tools and data the task needs. Comparing prices requires the vendor documents, so the developer disconnects the email tool and the order database that had been attached for convenience.